On Monday morning, the operations lead at a gym notices that the overnight reminder messages never went out. The job runs on a schedule in the gym's Base44 app, and he needs to find out why it failed.

The Base44 plugin for Claude includes a skill built for this kind of problem, base44-troubleshooter. It troubleshoots production issues using two kinds of evidence: backend function logs and workflow run history. The listing says to use it when investigating app errors, debugging function calls, or diagnosing why a scheduled job or automation failed. The missed reminders are the third case. Workflow run history and backend function logs are the records the skill draws on for that diagnosis, and the same skill applies if members later report an error in the app or a function call misbehaves.